A trivia-night app sends Claude very short prompts, and hand-placed reuse markers never seemed to save anything. A teammate suggests that letting the system choose the spot might follow friendlier rules.

It does not. Automatic prompt caching (one top-level `"cache_control": { "type": "ephemeral" }` in a Messages API request) and explicit breakpoints (`cache_control` on individual content blocks) run on the same caching infrastructure. Four things carry over unchanged:

- Minimum token thresholds apply to both.
- Context ordering requirements hold, with prefixes built from `tools`, then `system`, then `messages`.
- The lookback window, how far back the system searches from a breakpoint for an earlier cache entry, stays at 20 blocks.
- Pricing is identical: 1.25 times base input for 5-minute writes, 2 times for 1-hour writes, and a read price that depends on the model.

What changes is who positions the breakpoint: automatic caching puts it on the last cacheable block.